Full admin rights in hand, the lead developer of an appliance-manual translation tool assumes that bringing the company's own encryption key to Claude is a setting to flip on a quiet afternoon. Nobody at the company has ever requested the capability from Anthropic.

That request has to come first. Customer-managed keys (CMEK), where Anthropic encrypts data with a key held in AWS KMS, Google Cloud KMS, or Azure Key Vault, require access at the organization level. Being an Organization Admin permits attaching keys, but it is a separate requirement.

Access arrives through Enterprise Frontier Safeguards (EFS), which is in beta, or through Enterprise Data Controls. An organization taking the EFS route follows the "Get access" part of the EFS setup for Claude Platform. The translation company doesn't use EFS, so its developer either contacts the Anthropic account team about CMEK access or applies for Enterprise Data Controls.